To show how Claude Opus 4.8 has been integrated into working products, Letta and Browserbase give live demos that Anthropic says include real workflows and results. There are two demos in all, and they are the first item that Anthropic lists under what viewers will learn from its on-demand webinar "Building Agents with Claude Opus 4.8: Live Demos with Letta and Browserbase."